Choosing a tracer provider, recording content, attaching a conversation ID and switching spans off are all controlled from one place in the Anthropic Python SDK. The first three are dict entries, under the keys `tracer_provider`, `traces` and `conversation_id` respectively, and the last is the value `False` in place of a dict. That single OpenTelemetry setting is the `open_telemetry` argument of `Anthropic(...)`.

```python
from anthropic import Anthropic

traced = Anthropic(
    open_telemetry={
        "tracer_provider": provider,  # your TracerProvider
        "traces": {"content_mode": "content"},
        "conversation_id": "conv_42",
    }
)
untraced = Anthropic(open_telemetry=False)
```